**First time with the Anthropic Python SDK. What does a whole request look like if I want Claude Opus 5.5 to report its progress while using a tool?**

Call the beta client, because the `"updates"` display setting is in beta and each request needs `thinking-display-updates-2026-08-18`:

```python
client = anthropic.Anthropic()

response = client.beta.messages.create(
    model="claude-opus-5-5",
    max_tokens=16000,
    thinking={"type": "adaptive", "display": "updates"},
    betas=["thinking-display-updates-2026-08-18"],
    system="Before each tool call, say what you found and what comes next.",
    tools=[{
        "name": "read_file",
        "description": "Read a file in the repository.",
        "input_schema": {
            "type": "object",
            "properties": {"path": {"type": "string"}},
            "required": ["path"],
        },
    }],
    messages=[{"role": "user", "content": "Logins fail after an hour. Find out why."}],
)
```

The `display` value makes progress updates, the short notes between tool calls, come back with text in their thinking blocks. The system prompt asks for a note ahead of every call, although Claude Opus 5.5 can still skip one or write it as a text block.